An identity administrator at a pharmaceutical company gets a ticket: the discovery biology group should receive a new AI research application, and the rest of the company should not.

Claude Science is governed from the same admin console as the organization's Claude plan. Team and Enterprise plans include SSO via SAML, SCIM for user provisioning, role-based access controls, and admin-managed plugin and skill marketplaces.

The steps differ by plan. A Team admin enables Claude Science under capabilities settings. An Enterprise admin first scopes it to specific groups through a role that carries the Claude Science permission, and then enables the capability. Since his company is on Enterprise, he gives the discovery biology group a role with the Claude Science permission before turning the capability on.